**`agent_id` as the claim to match on**

`agent_id` is the claim to use in place of `sub` when your service verifies agent tokens from self-hosted Claude Managed Agents and you upgrade from 0.17.0 or earlier. The new release formats `sub` differently, so a deny rule written for the old format stops applying without any error. Add `iss` to the match if the service trusts several issuers. Where `sub` can't be avoided, accept both its current value and the new format, which ends like this, with `<tenant>` normally `default`:

```
/issuers/<tenant>/agent/<agent-id>
```